An engineer wrote a test meant to catch his legal-drafting assistant editing earlier conversation content. It always passes, and he can't tell whether the code is clean or the test is blind.

On Claude API models with preserved thinking, such as `claude-opus-5-5`, an edit before a thinking block fails the prefix check. A test for it earns trust once it has been seen failing. He should run a session through his own code that makes Claude think, then change something deliberately.

For this step he sends the beta header `anthropic-beta: thinking-binding-controls-2026-08-01` and this setting:

```json
{
  "thinking": {
    "type": "adaptive",
    "block_binding": {
      "prefix_mismatch_behavior": "drop_block"
    }
  }
}
```

With `"drop_block"`, the response's `input_transformations` array lists every invalid block, instead of the request stopping at the first one. After seeing the failure, he takes the deliberate change out and runs his real sessions.